Your permission mode in Claude in Chrome, the extension that lets Claude navigate websites on your behalf, determines whether Claude asks before visiting new sites. You can also grant site-level permissions for websites you trust. Claude then works on those specific domains without asking for repeated approvals.